**Changing effort without losing the prompt cache**

On Bedrock, Google Cloud and the Claude apps gateway, a Claude Code session with a newer model holds on to its prompt cache when the effort level is changed, and one keyword gets its turn run at xhigh effort. Anthropic lists these two improvements under Claude Code 2.1.347, where they concern the `/effort` command and the `ultrathink` keyword respectively.